**Planning the engineering work for self-hosted tool execution through Google Cloud**

Budget time for writing a worker if your team reaches Claude Managed Agents (beta) through Claude Models on Google Cloud (Anthropic managed) and wants tools to run on its own infrastructure. No ready-made worker is run there, so something you build has to poll the environment's queue, claim work, and execute tool calls. The interface that this process talks to directly is the Environments Work endpoints. Separately, keep the `ant` CLI or the SDK installed on the machine you work from, because starting sessions and checking stats happen there.